**Q: Is there a recommended way to write up an analysis so a colleague could reproduce it? I'm using Anthropic's Data Analyst plugin.**

The plugin's `/validate-data` skill sets documentation standards for reproducibility. It says every non-trivial analysis should be documented, and it provides a markdown template with a title followed by eight sections. These are the template's headings:

```markdown
## Analysis: [Title]

### Question
### Data Sources
### Definitions
### Methodology
### Assumptions and Limitations
### Key Findings
### SQL Queries
### Caveats
```

Question holds the specific question being answered, and Methodology lists the steps of the analysis approach in numbered order. The write-up ends with the queries used and the caveats for readers.